**Workspace rate limits in a Claude Console organization**

Workspace rate limits start out equal to the organization's: a workspace inherits the Claude API rate limits set for the whole organization. Workspaces partition API keys, spend limits, rate limits and usage reporting inside one organization, often one per team or environment. An admin who wants a particular workspace held below the organization values can cap it lower, and that change is made in the Claude Console.